Pine Labs Payments Assistant, the Claude marketplace plugin that connects Claude to a Pine Labs merchant account, looks up orders and transactions in three ways. It finds a single order by its Pine Labs order ID or by the merchant's own reference, it pulls orders and refunds over a date range, and it searches for a transaction by ID. The results show full status and a breakdown by payment method.